**Endpoints for `gateway_api_format: anthropic`**

`gateway_api_format: anthropic` is the default API format for an LLM gateway that serves the Claude for M365 Office add-ins. A gateway configured with this manifest value must expose two endpoints:

```
POST /v1/messages
GET /v1/models
```

`POST /v1/messages` sends messages to Claude, and it supports both streaming and non-streaming responses on that one path. `GET /v1/models` lists the models that are available.